Every night, a podcast network's developer runs a script that restores the house style guide, in case the show-notes agent rewrote it during the day. The agent runs on Claude Managed Agents (beta, header `managed-agents-2026-04-01`) in a self-hosted sandbox.

The shared copy can be protected without that script. Keep the guide in a memory store, whose memories the agent sees as files under `/mnt/memory/`, and attach the store in the session's `resources` with `access: "read_only"`. The agent's `write` and `edit` tools then refuse to change files inside that store's directory. The worker, the process on your host that downloads and syncs stores, never uploads anything from the directory.

One gap remains on local disk. Changes made through `bash`, or through a custom tool or MCP server served from the sandbox, are not blocked there, although they never reach the store.